**Q: A colleague told me the Picking the Right Model demo doesn't run the whole tau2-bench airline set, only 20 tasks. Is that right, and which ones?**

Your colleague is right. tau2-bench has 50 airline tasks, and to save time the workshop demo, as described in the eval-audit-and-sweep skill, uses a 20-task subset. The subset is difficulty-stratified, meaning it draws from several difficulty levels, with tasks ranked by Haiku's baseline pass rate across 3 trials. The IDs are passed to tau2 through the `--task-ids` flag:

```
0 1 2 6 8 9 10 11 14 15 16 17 18 19 20 22 31 33 41 42
```